# Do and don't: filtering Claude usage and cost data

These rules apply to both endpoints of the beta Usage and Cost Analytics API, `GET /v1/organizations/analytics/usage` and `GET /v1/organizations/analytics/cost`.

**Do** write each filter value as its own bracketed parameter, as in `models[]=claude-opus-5-6&models[]=claude-sonnet-5`. Any one of the values is enough for a match.

**Don't** put more than 100 values in one filter.

**Do** stack different filters to narrow a result. A row's usage has to satisfy all of them.

**Don't** add a `group_by[]` just to filter. Most dimensions that can be grouped have a list filter, and it works on its own.

**Do** copy model names exactly. The API returns no error for a misspelled name, and the name simply matches nothing.

**Don't** filter on a dimension that belongs to the other organization type. `api_key_id` is for Claude Console and `slack_channel_id` is for Claude Enterprise. In the wrong place the filter matches nothing and the dimension is `null` throughout.

**Do** expect an error, not silence, from `rbac_group_id`, `organization_id`, `claude_project_id`, project tags, and chat and session tags when they are unavailable to you.

**Don't** filter or group by `claude_project_id` or project tags from a Claude Console organization. The response is a `400` error. Only Claude Enterprise organizations with access to project tags can use them, so an Enterprise organization lacking that access gets the same `400`.

**Do** treat chat and session tags as covered by the project tag rules when you include them.

**Don't** assume that a parent organization's key behaves like an ordinary one for projects and tags, because separate rules govern it.